A security professional who reaches Claude through a third-party platform starts by asking that platform for an Anthropic enrollment link. Opening the link leads to Anthropic's Verification Portal, where the person signs in or creates an account and confirms that they want their account linked. From the Programs page they then choose "Cyber Verification Program" and click "Apply." This is the third-party route into CVP, the program that adjusts Claude's cyber safeguards for verified security work.